**The tool result: first stop for a failed transfer**

The tool result in Claude Code is the first thing to read when a connector file transfer (an experimental upload or download between Claude and an MCP server's tool) fails. It can say why the transfer failed, and your server isn't told when Claude refuses its response. If the result gives no reason, check which requests reached your server and which reached your storage. That pattern is the symptom to use in narrowing down the cause.